"Where did the holiday-returns agent go?" Hannah, a developer at an online furniture shop, remembers that a colleague retired it in January. She wants its ID to check an old log entry, but it is missing from the list that her script fetches from AWS.

The omission is the default behavior of the List Agents endpoint in Claude Managed Agents on Amazon Bedrock (beta). Archived agents are left out of the results unless the caller asks for them. The optional boolean query parameter `include_archived` defaults to false, and Hannah must set it to true:

```
GET /anthropic/v1/agents?include_archived=true
```

With that setting, archived agents are included in the `data` array together with the others. She can tell them apart by the `archived_at` field, which holds the date-time of archiving for an archived agent and is null for an agent that is not archived.